**Q: One source of lost reasoning in our agent just has no clean fix. How do I close that ticket responsibly?**

Close it with a documented decision. Under preserved thinking on the Claude API (Claude Fable 5.2, for example), editing already-sent history invalidates later thinking blocks, and some edits can't be turned into pure appends. For those:

1. Measure what the edit costs.
2. Set `prefix_mismatch_behavior` explicitly under the header, to `"error"` (fail loudly) or `"drop_block"` (degrade, keep serving). While a measured cause stays unfixed, production must not use `"error"`.
3. Log `input_transformations` or the 400s, whichever value you chose.
4. Record the cause as *measured and decided*, with the setting and its cost, so the next person doesn't reopen the debate.